If charges for a Claude 4.6 or later model on Claude Platform on AWS come out at 1.1 times the standard rate, one setting to check is the inference geography. That multiplier is what `inference_geo: "us"` applies to these models. Standard pricing comes with `inference_geo: "global"`, and since `"global"` is the default, usage that leaves `inference_geo` unchanged is not subject to the 1.1x multiplier.